**`tool_use` blocks from `computer_toolset_20260801`**

A `tool_use` block from `computer_toolset_20260801`, Claude's computer use toolset, puts the action name in `name` and adds `toolset_name`. Inputs have no `action` field, and their other fields are unchanged. Dispatch on `name` together with `toolset_name`. The earlier beta version `computer_20251124` returned this:

```json
{
  "type": "tool_use",
  "id": "toolu_01A9r5kQm2LxWc7vT3nZ4bJs",
  "name": "computer",
  "input": { "action": "left_click", "coordinate": [500, 300] }
}
```

The toolset returns this for the same click:

```json
{
  "type": "tool_use",
  "id": "toolu_01A9r5kQm2LxWc7vT3nZ4bJs",
  "name": "left_click",
  "toolset_name": "computer",
  "input": { "coordinate": [500, 300] }
}
```